**`ttlMs` on an MCP `Task`**

`ttlMs` is the time-to-live field of the `Task` object in the Model Context Protocol Tasks extension (SEP-2663, created 2026-04-27). It is a duration measured from the task's creation in integer milliseconds, and `null` means unlimited. After the TTL elapses, the server may discard the task. The value MAY change over the lifetime of a task. SEP-2663 is a historical record, so the current specification is authoritative.

```typescript
ttlMs: number | null;
```